**Letting account-free tools work right away on an OAuth connector**

A remote Model Context Protocol (MCP) server that uses OAuth may also offer tools that need no account. Whoever adds the server to Claude as a custom connector, whether a Pro or Max user or a Team or Enterprise owner, can make those tools usable immediately. The switch is in the three-dot menu found under Other options, and its label is "Sign in when needed."